A `[Text from file ...]` header line is no proof of origin in a Compliance API transcript (Claude Enterprise only), since a tool can return text that looks like such an entry. For text that Claude sent to a connector through a file, a check exists. Take an untruncated entry, compute the SHA-256 hash of the UTF-8 text after its first line, and compare it with the hash in the `tool_use` block's `input`. Saved connector results carry no hash, so this check does not apply to them.